**Q: Can I send a pull request to anthropics/claude-code-playground? I have a hook I'd love to add.**

You can open one, but it may never be reviewed. The GitHub repository anthropics/claude-code-playground is not accepting outside contributions yet. Its CONTRIBUTING.md explains that the repository is a playground that the Anthropic DevRel team shares as-is, and that the team does not have the capacity to review outside changes. Pull requests from outside Anthropic may therefore be closed without review. The door is not fully shut: if the team does accept an outside pull request, the CLA check, an automated check for the Contributor License Agreement, asks you to sign that agreement first.